The `### Commercial rates` section in the Claude for Manufacturing plugin's plant profile records which of four states each commercial rate is in, and every rate is in exactly one. "Set in environment" is recorded by variable name only, never by value. "Confirmed in profile" includes who gave the rate and the date. Both price the job, as does "placeholder", which carries the label "placeholder rate — not confirmed". "Not set" prices nothing and blocks the line it feeds.

```markdown
- **Labor rate:** set in environment (MFG_LABOR_RATE)
- **Labor rate:** not set - see gaps
```